**`order_by=updated_at` on the remote session list**

`order_by=updated_at`, paired with `updated_at.gte` or `updated_at.gt`, makes the Claude Compliance API list Claude Enterprise remote sessions active since a given time, least recently active first. Here `updated_at` means the time of the latest transcript activity. Results can include sessions last active slightly before your cutoff. Use it to keep an export current after one full listing in the default order.

```bash
curl --fail-with-body -sS -G \
  "https://api.anthropic.com/v1/compliance/apps/sessions/remote" \
  -H "x-api-key: $ANTHROPIC_COMPLIANCE_ACCESS_KEY" \
  -H "anthropic-version: 2026-10-21" \
  --data-urlencode "order_by=updated_at" \
  --data-urlencode "updated_at.gte=2026-12-03T08:00:00Z" \
  --data-urlencode "limit=500"
```